# Troubleshooting: web search or code execution is missing in a Claude Office add-in on a third-party platform

**Symptom.** In Claude for Excel, PowerPoint, Word or Outlook, connected through a cloud provider or LLM gateway, Claude can't search the web or run code, although both features work under a Claude account sign-in.

**Check 1: the provider.** Amazon Bedrock supports neither feature. Vertex AI offers web search but not code execution. Web search is available on Vertex AI direct, Foundry direct, and gateways that the add-in recognizes as routing to Vertex AI, Foundry or the Anthropic API. Code execution is narrower: Foundry direct, plus gateways recognized as routing to Foundry or the Anthropic API. In every case the provider must also allow the feature.

**Check 2: the Foundry hosting type.** Code execution on Microsoft Foundry requires a deployment hosted on Anthropic. A deployment hosted on Azure doesn't have it.

**Check 3: the gateway's response ID.** This check applies when the gateway uses:

```yaml
gateway_api_format: anthropic
```

The add-in works out the destination from the `id` in the gateway's response. The gateway has to forward the provider's response ID exactly as received, so confirm that it doesn't rewrite that value.

**Check 4: timing.** Availability is tested when the add-in connects and again when you change models.

**Related symptom: code runs, but can't use an uploaded file.** This is expected. Third-party platforms accept file uploads, but uploaded files aren't available to code execution. Skills do work on these paths: built-in skills, skills your admin provides and skills users upload are all supported.